**The `seo-ai-visibility` skill**

`seo-ai-visibility` is a skill, meaning a set of instructions for one task, in the Claude Small Business plugin (Pro, Max, Ultra, Team and Enterprise plans). It checks how easily customers can find a business on search engines and AI assistants, and it gives the fixes. No connectors are required to run it; Shopify and Wix are optional.